# Decision Guide: Which Memory Setting Does an nf-core Run Need?

The troubleshooting reference of the nextflow-development skill, in the bio-research plugin of Anthropic's knowledge-work-plugins repository, gives several values for the `--max_memory` flag. The value to use depends on the symptom.

**What does the machine offer?** Run `nproc` for the CPU count, `free -h` for memory and `df -h .` for disk. The reference's general example of limits is `--max_cpus 8 --max_memory '32.GB' --max_time '24.h'`.

**Did the run end with exit code 137 or 143?** Both mean out of memory, according to the nf-core docs that the reference cites. Use `--max_memory '32.GB'`, or `'64.GB'` if the data is whole-genome sequencing (WGS).

**Was the code 104, 134, 139 or 247?** These also mean out of memory. No figure is attached to them, and the fix is to increase `--max_memory`.

**Did the STAR index fail in an RNA-seq run?** Either raise memory with `--max_memory '64.GB'` or supply an index that is already built with `--star_index /path/to/star/`.

**Did Sarek run out of memory on WGS data?** The Sarek-specific setting is the largest in the reference:

```bash
--max_memory '128.GB' --max_cpus 16
```

**Is the remedy something other than memory?** For DeepVariant GPU issues in Sarek, make sure that the NVIDIA Docker runtime is configured, or accept the slower CPU mode. For failed strandedness detection in RNA-seq, state the value yourself, for example `--strandedness reverse`. The common values are `forward`, `reverse` and `unstranded`.